**Design note: an adoption report for a Claude Enterprise organization**

*Goal.* Leadership wants a recurring report, generated by a script, on how widely Claude is used across the company.

*Data source.* The Claude Enterprise Analytics API supplies everything, from endpoints under `https://api.anthropic.com/v1/organizations/analytics/`. Each cURL request sends the Analytics API key as `x-api-key` and includes an `anthropic-version` header.

*Headline figures.* Activity summaries give organization-level counts of daily, weekly, and monthly active users, together with seat counts and pending invites. The report places active users next to seats.

*Feature uptake.* Adoption breakdowns exist for classic projects, the new projects experience, skills, and connectors, so each gets a panel.

*Per-person detail.* User activity data is daily and per user. For chat it covers conversations, messages, projects, files, and artifacts. For Claude Code it covers sessions, commits, pull requests, lines of code, and tool actions. Chat and Cowork unified, which brings Cowork's features into claude.ai chat, contributes chat activity and Cowork sessions, and other Claude products are included as well.

*Plan dependency.* Engagement and adoption data comes with every Enterprise plan, so the panels above work regardless of plan. Cost is different. The API's cost and usage endpoints, which track token usage and cost over time per user and for the organization, apply to usage-based Enterprise plans. On a seat-based plan they show usage credits only.

*Out of scope.* Staff who only want to browse engagement and adoption numbers can use the Analytics dashboard at claude.ai/analytics/activity. Conversation content, raw activity events, and individual user actions are served by the Compliance API.